`cobrowse.on(eventName, callback)` is the pattern for handling session events on a `ZoomCobrowse` instance, as shown in the Cobrowse SDK features reference of the partner-built Zoom plugin for Claude. Three events appear there. `sessionStarted` passes a session object exposing `session.pin`, `agentJoined` passes an agent object exposing `agent.name`, and the `sessionEnded` handler takes no argument.

```javascript
cobrowse.on('sessionStarted', (session) => {
  console.log('Session started:', session.pin);
});

cobrowse.on('agentJoined', (agent) => {
  console.log('Agent joined:', agent.name);
});

cobrowse.on('sessionEnded', () => {
  console.log('Session ended');
});
```